**Smart reports in Claude Enterprise: off by default until an Owner enables them, correct?**

Correct. Smart reports, the Claude beta feature that reports on the work getting done with Claude, its cost and session friction, are off until an Owner of the organization turns them on. Being on an Enterprise plan is required for the beta but doesn't activate the feature. Anthropic's September 10, 2026 announcement names two roles: an Owner switches smart reports on, and an admin picks the team, time range, products and questions for a report. If an admin on an Enterprise plan can't run one, whether an Owner has enabled the feature is worth checking.